**We have an old, very wide range on our Claude IP allowlist. Will the Admin API force us to drop it? What are the caps, anyway?**

It can stay: a range or list already beyond the limits is allowed to remain. If you remove an over-limit range, though, you can't add it back.

The IP allowlist endpoints (beta, `admin-ip-allowlist-2026-10-22`) answer a breach of each cap with a 400:

- The list holds up to 1,000 ranges; growing past that returns `ip_allowlist_too_many_ranges`.
- Additions plus removals in a single request can total 450; more returns `ip_allowlist_too_many_changes`.
- A newly added range can be as broad as `/8` in IPv4 or `/32` in IPv6. Anything wider returns `ip_allowlist_range_too_broad`, and `ip_range` names the range you need to split into narrower ones.